At a small grant-writing consultancy, an internal tool sends uploaded reports straight to Claude and shows "Something went wrong" whenever a request fails. Aisha, who looks after the tool, sees two problems in the logs. Oversized reports are discovered only after the request has been sent and failed, and enormous reports that happen to fit the model go through at whatever cost.

Both come from sending requests to the Claude API without token counting. An app with no advance count learns that an input is too long only when the request fails, and it sends every input that fits, however expensive. Calling `client.messages.count_tokens()` in Python first, with the same model and messages, returns the request's input tokens for free. Aisha can compare that number with a limit she sets, send only requests below it, and tell a colleague to try a shorter file otherwise.